An artifact's files, along with any saved data that a coworker can see, may be included in that coworker's version when they make their own version of the artifact in Claude. Anthropic noted this on December 9, 2026, when describing how artifacts get listed on Explore, the beta page where coworkers find one another's shared artifacts. An artifact appears there when its owner shares it with their company and leaves on the option named Show on Explore.